**Q: We're about to move Claude Desktop to a 3P deployment with Console sign-in. What will people see afterward? I figure Claude Code's `forceLoginOrgUUID` keeps them in our Console org.**

It doesn't. After the move to a third-party (3P) deployment, people may pick any Claude Console organization, a personal one included, even when Claude Code's `forceLoginOrgUUID` is set. To narrow that choice, keep the device on its managed profile. As for what changes, beginning with the app's next launch people sign in through Claude Console and have no way to switch the app to a claude.ai account. Sessions that they started earlier with a claude.ai account no longer appear in the Code tab's list.